A career adviser is meeting a design student who already has a full schedule and asks what she would gain, beyond money, from leading AI activities at her school with Anthropic.

Anthropic lists three reasons to join a Claude campus program. The first is access to AI workshops led by the Anthropic team, where ambassadors gain AI skills while collaborating with Anthropic's teams to bring AI fluency to their campus. The second is community: ambassadors connect with other students from around the world who see the potential for AI to expand human flourishing. The third is a voice in the product. Ambassadors get the chance to engage Anthropic teams on Claude features or product ideas, and Anthropic says their input can influence Claude's development. The adviser can set these beside the student's other commitments, noting that the program is closed for Fall 2026.